**`Esc` in agent view's input with vim editor mode (Claude Code v2.1.239)**

Vim editor mode in Claude Code gives the prompt vim-style INSERT and NORMAL modes. Claude Code v2.1.239 changed how `Esc` behaved in the input of agent view, the research-preview screen for background sessions opened with `claude agents`. With vim editor mode on, pressing `Esc` there switched from INSERT to NORMAL mode and kept the typed text, the same as in the main prompt. Before v2.1.239, `Esc` cleared the input.